**Q: Forty turns into a cached coding session, the user asks Claude for something much harder. Can I raise effort without throwing the cache away?**

Yes, if your model supports per-message effort. Per-message effort sets a new effort level through a `system` message placed in `messages`, and the prompt cache is kept. Changing the top-level `output_config.effort` on the next Messages API request also switches the level, but it can invalidate all or part of the cache. Not every model offers the per-message route. Claude Sonnet 5.5 does on supported platforms, using a per-message `output_config`, with one catch: under `thinking: {"type": "between_tools"}`, a per-message `output_config.effort` at a different level returns a 400 error. Use adaptive thinking on that model to vary effort by turn.